**How do I get access to Claude Mythos 5.2?**

*I already have a Claude API account. Isn't it just a matter of changing the model name?*

An account alone isn't enough. Claude Mythos 5.2 is restricted to organizations that have been verified through one of Anthropic's verification programs, and the [Cyber Verification Program](https://support.claude.com/en/articles/14604842) is one example. You can ask for access in two ways: apply to whichever program matches your use case, or get in touch with your account team. If you want to begin right away, Claude Fable 5.2 has the same capabilities and is open to all customers on the Claude API as `claude-fable-5-2`.